A backend engineer at a car-rental marketplace is deciding what identifies a customer in incoming agent tokens. The issuer URL alone looks sufficient today, but the team may later accept tokens signed by other providers.

For workload authorization grants from Claude Managed Agents (beta, available by request), the issuer does map to one customer, because each customer gets a unique issuer URL. The required check is that the JWT's `iss` exactly matches a customer issuer stored on the authorization server.

Other issuers can work differently. Some serve many customers from one URL and tell them apart by the `tenant` claim. For that reason the engineer should consider requiring `tenant` to match the customer in addition to `iss`. In a Managed Agents grant, Anthropic sets `tenant` to the ID at the end of `iss`.